A systems administrator at a manufacturing company uses Claude Enterprise and needs a new group for the quality assurance staff. He would rather create it from his provisioning script than by hand, and he wants to know how it will be labeled afterward.

The Claude API's beta Organization API has Create RBAC Group for this, where RBAC stands for role-based access control:

```
POST /v1/organizations/rbac_groups
```

The call creates an RBAC Group in the Claude Enterprise tenant. Any group made through the API receives the source type `"direct"`. That label differs from `"scim"`, the source type of groups provisioned by an identity provider. When the administrator later looks at his quality assurance group, its `"direct"` source type will reflect that his script created it via the API.